**Is there a race where my Claude Managed Agents create call returns before the messages I bundled with it have been stored?**

No. In Claude Managed Agents (beta), every event in `initial_events`, the list that seeds a session at creation, is validated and persisted before the create response comes back. The events are handled in list order, and the server assigns each one an ID.

The result is exactly what you would get by posting those events to the send events endpoint immediately after creating the session. That equivalence covers content as well: the per-event content rules are the same in both places, so seeding gives you no looser or stricter format for an individual event. One thing can look like a race but isn't. The create response doesn't echo the events, so you list the session's events to see them.